A new engineer on a logistics team inherits a Claude-based tool that classifies shipping emails. He is told that a quality test was built for it with `/claude-api build-eval`, and he wants to read the model's actual conversations for a few failing cases.

An eval built by that claude-api skill command keeps its artifacts under `.claude/hillclimb/<flow>/`, where `<flow>` is the name of the flow being evaluated. The run transcripts he wants are in `traces/` directories inside that tree. Transcripts are left out of the recommended commit, so a fresh clone may not have them.

He should not expect everything to be in that one place. The runner, the script that sends each input through the app, and the input files may live elsewhere in the codebase, because the workflow fits the eval to the structure the repo already has.